# How to pick tools and sub-agents for a drafting agent in the Agent SDK workshop

Anthropic's Agent SDK workshop (anthropics/agent-sdk-workshop) lists ten short agent ideas that need nothing beyond its existing tool library. Each one names its tool categories (groups of library tools, taken from `knowledge`, `schedule`, `memory`, `support`, `code` and `ops`) and its sub-agents (helper agents, taken from `researcher`, `verifier`, `classifier`, `writer` and `summarizer`). Four of the ten draft a document, and they make a useful pattern for a drafting agent of your own.

1. **Name the input and the output.** QBR prep goes from account data plus a playbook to the narrative of a QBR (quarterly business review). The Postmortem assistant goes from an incident to a postmortem skeleton. The Release notes writer goes from a changelog to notes that a person can read. Meeting debrief goes from rough notes to action items and follow-up emails.
2. **Start with what all four share.** Each lists the `knowledge` category and the `writer` sub-agent.
3. **Add the category tied to the subject.** QBR prep adds `support`, the Postmortem assistant adds `ops`, the Release notes writer adds `code`, and Meeting debrief adds `schedule`.
4. **Choose the second sub-agent.** QBR prep and the Postmortem assistant pair `writer` with `researcher`, and both also include `memory`. The Release notes writer and Meeting debrief pair `writer` with `summarizer`, and neither includes `memory`.

The finished mappings are:

| Agent | Tool categories | Sub-agents |
|---|---|---|
| QBR prep | `support`, `knowledge`, `memory` | `researcher`, `writer` |
| Postmortem assistant | `ops`, `knowledge`, `memory` | `researcher`, `writer` |
| Release notes writer | `code`, `knowledge` | `summarizer`, `writer` |
| Meeting debrief | `knowledge`, `schedule` | `summarizer`, `writer` |